Before a planning meeting, Lars, newly made an Owner of his engineering consultancy's Claude Enterprise organization, is asked what he can actually decide about Claude reaching the firm's drive, wiki and tracker. He wants a worksheet with the right columns.

Three columns cover it. Connectors give Claude access to other applications, and an Owner or Primary Owner holds three controls over them. The first is which connectors are added to the organization. The second is per-group scoping, meaning which groups get each connector. The third is access depth, read-only or read-write, and it applies only where a connector offers that choice. Lars can list each application as a row and note whether it is added, which groups receive it, and at what depth. Whether a member connects their own account is not among his controls by default; that step belongs to the member.